# Extension points in the Claude Agent SDK for Python

The early releases of the Python SDK (named the Claude Code SDK until version 0.1.0, the Claude Agent SDK afterwards) added four ways to extend an agent.

**Custom tools.** Version 0.0.22 introduced custom tools, implemented as in-process servers for MCP, the Model Context Protocol. Their output grew richer in version 0.1.4, when tool calls to SDK MCP servers became able to return image content blocks.

**Hooks.** Hooks, which a developer implements as callbacks, arrived in the same 0.0.22 release. Version 0.1.3 gave those callbacks strongly typed inputs built with Python's TypedDict, among them `PreToolUseHookInput`, `PostToolUseHookInput` and `UserPromptSubmitHookInput`. A hook callback then received fully typed input parameters, which improved IDE autocomplete and type safety.

**Subagents.** Version 0.1.0 made it possible to define subagents programmatically. The `agents` option holds the definitions inline in code, so an application can build agents dynamically and does not depend on files for them.

**Plugins.** Version 0.1.5 let an application load Claude Code plugins through the SDK. Plugins are listed in the `plugins` field of `ClaudeAgentOptions`, the SDK's options type, using the `SdkPluginConfig` type, which supports loading a local plugin by its path. Through this route an SDK application gains the custom commands and capabilities defined in a plugin directory.

The last two differ in where the definition lives. A programmatic subagent is written in the application's Python code, whereas a plugin's commands and capabilities sit in a directory that the application points to by path.